**Q: I read that Claude's web search tool is eligible for zero data retention. That holds for every version of the tool, right?**

Not by default. The web search tool is eligible for zero data retention (ZDR), with restrictions applying to Covered Models, and it is eligible for HIPAA readiness. The newer versions are an exception.

`web_search_20260209` and later versions, which include `web_search_20260318`, are not eligible by default for Legacy ZDR, EFS ZDR, or HIPAA readiness. The cause is dynamic filtering, in which Claude writes and runs code to filter search results before they reach the context window. The basic version, `web_search_20250305`, predates that feature. On the newer versions, you can turn dynamic filtering off by setting `"allowed_callers": ["direct"]` on the tool.